To show an out-of-stock item, the weekly inventory report in Anthropic's StockPilot workshop uses four columns: SKU, Product, Warehouse and Days out. To show an open purchase order it uses five: PO, SKU, Qty, Supplier and ETA. These are the Stockouts table and the Open POs table, as laid out in the template of the weekly-report skill in the anthropics/cwc-workshops repository.